**We've been using a client secret with Claude Platform OAuth and are moving to JWT assertions. What changes in the requests?**

One parameter goes out and two come in. A confidential client of Claude Platform OAuth (beta) can authenticate either way in the body of `POST` requests to the pushed authorization request (PAR), token and revocation endpoints.

With a secret:

```
client_id=YOUR_CLIENT_ID
client_secret=YOUR_SECRET
```

With a client assertion, a JWT from your identity provider:

```
client_id=YOUR_CLIENT_ID
client_assertion_type=urn:ietf:params:oauth:client-assertion-type:jwt-bearer
client_assertion=JWT_FROM_YOUR_IDENTITY_PROVIDER
```

`client_secret` stands in place of the two assertion parameters, so remove it when you add them. Keep `client_id`, which is required even with a client assertion. Apply the change to all three endpoints, including revocation.